`"type": "limited"` plus an `allowed_hosts` list is the strongly recommended `networking` setting for an `environment_variable` vault credential in Claude Managed Agents (beta), since the key is then never shared with unauthorized hosts. In Python:

```python
"networking": {
    "type": "limited",
    "allowed_hosts": ["api.notion.com"],
},
```

`"type": "unrestricted"` exists for callers that reach domains you cannot enumerate in advance. The setting governs which requests use the secret and not which are allowed. A secret-substituted request succeeds only if the environment level includes the domain too, through `unrestricted` networking or its own `allowed_hosts` entry.